**Q: I'm new to Claude Managed Agents. I've got a session streaming in Ruby and lots of events fly past. Which one holds what the agent actually says, and how do I show it?**

Look for events whose type is the Symbol `:"agent.message"`. Such an event has a `content` collection of blocks, and the words are in each block's `text`. Loop over the blocks and print them:

```ruby
stream = client.beta.sessions.events.stream_events(session.id)
# send your user.message here, after the stream is open

stream.each do |event|
  case event.type
  in :"agent.message"
    event.content.each { |block| print block.text }
  else
    # ignore other event types
  end
end
```

This example from the Ruby SDK's `client.beta` namespace covers only text output. A full loop also handles tool calls, errors and session status events.